**I'd like to trial a customer-managed key on our EFS workspace for a week and detach it if it's a hassle. Doable?**

No, a trial like that isn't possible. Attaching a customer-managed key to a workspace is permanent, so treat it as a final decision for any workspace that uses Enterprise Frontier Safeguards (EFS, in beta).

Choose the key carefully, too. With customer-owned storage, the Google Cloud Storage bucket that holds the workspace's Sealed Safety Data has its own encryption key. The workspace's customer-managed key should be a different key from that one, so plan on two keys: one for the bucket and a separate one for the workspace.